**`"discover": false` in `mcp_servers` for Claude for M365**

Setting `discover` to `false` on an entry in `mcp_servers` is the fix when an MCP server needs no authentication but its connector shows "Connect" in the Claude for M365 add-in on a third-party platform deployment:

```json
"discover": false
```

In that situation, "Connect" offers a sign-in that the server can't complete. The change may not be visible at once, because an add-in that is already running can keep showing "Connect" until it reloads.